`Cross-matter context:` is a flag in the practice-level CLAUDE.md of the litigation-legal plugin in Anthropic's claude-for-legal repository, and its default is `off`. According to the plugin's `matter-workspace` skill, when the flag is off a skill working in matter A "never reads" files in `matters/B/` for any other matter B. The skill calls this "the confidentiality guarantee the setting exists to provide."